One run, two runs or three: how much evidence stands behind a model's cost per solved coding task depends on which Claude model it is. A single run is the norm, as with Claude Opus 4.7, Claude Opus 4.8 and Claude Sonnet 4.6. Two runs back the points for Claude Sonnet 5, Claude Sonnet 5.5, Claude Opus 5 and Claude Opus 5.5, and three back Claude Fable 5. What all points share is shipped defaults and a common set of 478 problems. This comparison is Anthropic's SWE-bench Pro upgrade ladder for Claude Platform models.